**Q: Are there plans to change what MCP tool calls return? I maintain a client and would like some warning.**

Yes, a redesign is planned. The Model Context Protocol (MCP) roadmap last updated on 2026-11-16 lists a deliverable called "tool result shape" under "Improved Primitives." The Core Primitives Working Group, which is forming during this roadmap period, would redesign the `tools/call` interface with two goals: resolving fidelity disparities among return types, and streamlining how structured and unstructured output are handled. The motivation is that `tools/call` can return `content` and `structuredContent` together, which has led to diverging implementations. Since roadmap items are current thinking rather than firm commitments, the redesign may be delivered differently or deferred.